**Q: When a lookup fails in my MCP tool, I figure I should return an error result instead of throwing. Correct?**

Correct. The tool-design reference in the `build-mcp-server` skill (`mcp-server-dev` plugin) says to return MCP tool errors rather than exceptions that crash the transport. A tool error sets `isError: true` and carries a text message in `content`, with enough detail for Claude to recover or retry differently:

```typescript
if (!item) {
  return {
    isError: true,
    content: [{
      type: "text",
      text: `Item ${id} not found. Use search_items to find valid IDs.`,
    }],
  };
}
```

Note the second sentence of the message. The reference says that the hint to use `search_items` turns a dead end into a next step.